**A calendar reminder to check for late feedback**

Each morning an alarm tells a recruiting operations specialist at a software company to see whose interview feedback is complete and to prepare summaries. When he forgets, the panel meets empty-handed.

A scheduled task in Claude Cowork takes this over. He types `/schedule` in the prompt, or opens **Scheduled** in the Cowork sidebar, and describes the recurrence:

```
/schedule Weekdays at 9am. Check the hiring folder for candidates with all scorecards in, run /recruiting-pipeline on each, and write the brief to Hiring/<role>/debrief.
```

Every weekday morning, Cowork checks the hiring folder for complete scorecard sets. It runs `/recruiting-pipeline`, the Human Resources plugin skill he has customized, on each such candidate and writes the debrief brief to that role's debrief folder. The brief is then waiting before the debrief starts.